**My plan for pulling a cluster out of our Claude Enterprise MCP tunnel: revoke its tokens, wipe its secrets, then shut it off. Anything wrong?**

The sequence is off, and three steps are missing from the front. Removing one install (one cluster's or host's copy of the tunnel stack) while others remain runs in this order:

1. Work out which installs share the certificate authority (CA).
2. Move the CA, but only when a first Docker Compose host leaves and added hosts using its certificate stay.
3. Test a remaining install.
4. Stop the departing install.
5. Revoke its tokens.
6. Revoke its CA, provided nothing else uses it.
7. Delete its credentials.

Shutdown therefore precedes revocation, and deletion is last. If this is the tunnel's final install, remove the tunnel instead.